**A verdict was sent, yet the terminal is still waiting**

No error appears, the channel server sent its allow or deny, and the permission dialog in the Claude Code terminal remains on screen. Claude Code applies a relayed verdict only when its ID matches a request that is still open, and it discards any other without notice. One cause to check is therefore a wrong `request_id` in the `notifications/claude/channel/permission` notification. This concerns permission relay in channels, a research preview that Team and Enterprise organizations switch on explicitly.